# How to build an approval prompt with the Python Agent SDK

In the Python Agent SDK (`claude-agent-sdk`), a tool permission callback has the type `CanUseTool`. It is an async function that takes the tool's name, its input parameters and a `ToolPermissionContext`, and resolves to a `PermissionResult`, which is either `PermissionResultAllow` or `PermissionResultDeny`.

1. **Pick the headline.** `context.title` holds the complete prompt sentence, for example `Claude wants to read foo.txt`. Use it as your primary text whenever it is present.
2. **Add the subtitle.** `context.description` is a human-readable line meant for that spot.
3. **Label the action.** `context.display_name` is a short noun phrase like `Read file` that fits on a button.
4. **Explain the request.** `context.blocked_path` names the file path that triggered it, when one applies, such as a Bash command reaching outside the allowed directories. `context.decision_reason` gives the reason; when a PreToolUse hook returned `"ask"`, it carries that hook's `permissionDecisionReason`.
5. **Return the answer.**

```python
async def can_use_tool(tool_name, input_data, context):
    print(context.title or f"Tool request: {tool_name}")
    for line in (context.description, context.blocked_path, context.decision_reason):
        if line:
            print(line)
    label = context.display_name or tool_name
    if input(f"{label}? [y/n] ") == "y":
        return PermissionResultAllow()
    return PermissionResultDeny(message="The user declined")
```

The context dataclass has five further fields: `suggestions`, `tool_use_id`, `agent_id`, `auto_mode_unchecked` (default `False`) and `signal`. Don't wire a cancel button to `signal`, because it is only reserved for future abort signal support.